Two settings decide whether an Idira Secure Workload Access (SWA) JWT-SVID, a SPIFFE identity token, is short-lived enough to be exchanged for Claude API access. On the SWA side there is the trust domain's `jwt.token_ttl`, which can be reduced. On the Anthropic side there is the federation issuer's maximum lifetime, which can be increased in the Claude Console. Adjust one of them when a Workload Identity Federation exchange returns a `401` `authentication_error` and the Authentication events tab names the reason `jwt_lifetime_too_long`.